**So I've got the PostHog plugin connected to Claude Code and I'm staring at the prompt. What sort of thing can I say to it?**

Ordinary sentences are the intended input. The PostHog plugin's listing in the Claude plugin marketplace suggests "What are my top errors this week?" for error tracking and "Create a feature flag for 50% of users" for flag management. For A/B testing it offers "Create an experiment to test the new checkout flow", and for analytics, "Query page views by country". Two of these prompts retrieve data and two create something in PostHog. According to the listing, Claude handles the API calls behind such requests.